**Enterprise-Managed Authorization extension for MCP**

Enterprise-Managed Authorization is an official Model Context Protocol (MCP) extension that provides centralized access control via an enterprise identity provider (IdP). Its identifier is `io.modelcontextprotocol/enterprise-managed-authorization`. The extension applies only when both client and server declare support for it in the `extensions` field of their capabilities. Its client support is tracked separately from the core MCP authorization features, so check the extension's specification and the `modelcontextprotocol/ext-auth` repository for the latest status.